**We're expanding to China, Japan, Korea and Indonesia. I assumed Claude handles Indonesian better than the other three because it uses Latin letters. Do the scores show that?**

They don't. Here are zero-shot results on Global-MMLU, a multilingual version of the MMLU test set, using adaptive thinking at `max` effort and expressed relative to each model's own English score:

| Language | Claude Fable 5.2 | Claude Opus 5.6 | Claude Sonnet 5.6 | Claude Haiku 5.5 |
| --- | --- | --- | --- | --- |
| Chinese (Simplified) | 99.6% | 99.2% | 98.9% | 97.7% |
| Japanese | 99.5% | 99.0% | 98.7% | 97.4% |
| Korean | 99.6% | 99.0% | 98.5% | 97.0% |
| Indonesian | 99.4% | 99.2% | 98.6% | 97.1% |

Within each model, the gaps are under about 1 percentage point, which is measurement noise. The numbers compare languages and don't rank models.